# How to keep Claude Tag instructions in version control without losing them to manual edits

This guide is for Claude Enterprise organizations, the only ones that can use the Claude Tag API (beta). Claude Tag is Claude answering in Slack threads when someone mentions it in a channel. The goal is for a repository to define each channel's instructions.

**1. Apply the stored configuration.** With a key that has the `read:claude_tag` and `write:claude_tag` scopes, send the settings using the Python SDK:

```python
import anthropic

client = anthropic.Anthropic()

channel = client.beta.organization.claude_tag.slack_channels.create(
    slack={"workspace_id": "T01ABCD2EFG", "channel_id": "C05HJKL6MNP"},
    settings={"instructions": "Answer in the language of the question."},
)

print(channel.id)
```

For a channel that is already set up, this call replaces the settings you send and keeps the others.

**2. Expect other writers.** The same settings are editable from three places: the API, claude.ai, and Slack. None of them outranks the others. The most recent change is the one that wins, so a person's edit made after your deployment overrides what the repository says.

**3. Turn to Claude Tag read-only mode.** It exists for this situation and blocks most manual changes to Claude Tag settings. It doesn't block all of them, so the repository and the live settings can still differ.

**4. Audit what is live.** Besides changing how Claude behaves in a channel or workspace, the API reports which settings apply and where each comes from. In a channel's JSON, `settings` holds only the values that the channel itself stores, not inherited ones, and `sources` names the level each stored value comes from. Compare those values with the repository to find the edits that read-only mode let through.